A property-listing writer for estate agents serves some accounts with one Claude model and some with another. To pass on mid-chat notes like "the price was just reduced", its code sends the newer message format first and retries with a fallback if the call fails.

That trial-and-error approach should go. Whether to send a mid-conversation system message (a `role: "system"` entry in the Claude API's `messages[]`) is decided in advance from two known values, the model ID and the platform, and never by catching an error. Claude Opus 5 supports it, for instance, while Claude Sonnet 5 does not.

Where it is unsupported, the note goes into a user turn:

```json
{"role": "user", "content": [
  {"type": "text", "text": "<system-reminder>The price was just reduced.</system-reminder>"},
  {"type": "text", "text": "Rewrite the headline."}
]}
```

Unlike `role: "system"`, this block can be forged by anything that writes to user-visible input.